**1M context by default on cloud providers in Claude Code 2.1.287**

One million tokens of context became the default for Opus 4.7+ and Fable when Claude Code 2.1.287 runs them through Bedrock, Vertex, Foundry or the Claude apps gateway. Users on those platforms get the 1M window with no `[1m]` suffix. Anyone who prefers to stay at 200K can do so by setting `CLAUDE_CODE_DISABLE_1M_CONTEXT=1`.